Reviewing a colleague's pull request, a senior engineer at an energy trading firm sees a Claude Code plugin that holds a persistent two-way connection to a price feed. He wants a checklist to review it against.

The connection is a WebSocket MCP (Model Context Protocol) server, and the plugin-dev toolkit's server types reference (anthropics/claude-plugins-official) gives five best practices for that type:

1. Use WSS (secure WebSocket), never WS.
2. Implement heartbeat/ping-pong, the keep-alive messages on the connection.
3. Handle reconnection logic.
4. Buffer messages during disconnection.
5. Set connection timeouts.

The first item is visible in the configuration. The `type` field stays `ws`, and the URL must use the secure scheme, as in this example:

```json
{
  "realtime": {
    "type": "ws",
    "url": "wss://mcp.example.com/ws"
  }
}
```